An MCP (Model Context Protocol) server that needs more input from the user has two routes under the 2026-07-28 specification, and both use an `elicitation/create` request. When the information is non-sensitive, such as a GitHub username, the client can present a form, and the server describes it with `ElicitRequestFormParams` (mode `"form"`). The other route sends the user to a URL, which is how the specification's own example handles a sensitive value, an API key. That route is described with `ElicitRequestURLParams` (mode `"url"`).